`ant apply`, a command of the Anthropic CLI, is the recommended way to manage Claude Managed Agents resources in a project that does not already use Terraform. Anthropic also offers a Terraform provider, but the recommendation for a codebase with no Terraform in it is the CLI command. The condition is about the project's current tooling: `ant apply` is the advice when Terraform is absent.